Three permission levels, Always allow, Needs approval, and Blocked, let a user control what Claude may do in a Titan business email account. The choice is made tool by tool in Claude's connector settings, so one tool can be blocked while a different one stays allowed. This per-tool control applies to Titan MCP, the integration offered in the Claude marketplace as the Titan Email plugin.